**Q: We're running the Claude Cookbook's content policy enforcement pipeline and one extracted field keeps coming back null more and more often. Is something broken? And what am I supposed to do with `needs_review`?**

Send `needs_review` verdicts to human reviewers, and track how often they occur. In "Content policy enforcement with Claude", Claude extracts typed fields from content by following each field's description, and a field can be null when its value can't be determined, such as a sign-up bonus with no stated amount. Rising nulls on one field usually mean that field's description needs work, so start by rewriting it and re-running the evaluation against your labeled samples.